**We added two people to our Claude Team plan and got invoiced the same day. Isn't that supposed to roll into the next renewal?**

No, mid-cycle changes aren't held for the renewal. On a Claude Team plan bought directly on the web, when an owner adds members or upgrades seats in the middle of a billing cycle, your organization is invoiced right away. That document is called a seat change invoice.

The charge is prorated, meaning it covers only the part of the cycle that remained when the seats were added or upgraded, so it comes to less than the full seat price. Full price applies at renewal, when each seat on the plan at the start of the new cycle is charged.